Calls stuck in the `running` state can be left behind by a crash in an async tool loop on the Claude Messages API. Say a background test run has finished, its late result is ready to go out, and a quick tool then raises an error that stops the loop. The program drops both that result and Claude's response, so the test call is never marked as ended. If the application later sends this conversation to the API again, the request can come back with the `unexpected tool_use_id` error.